**Q: I'm filling in a dependency spreadsheet. Launch date and end-of-life date for Claude Opus 5.5?**

Put September 22, 2026 in the launch column, since that is the day Claude Opus 5.5 (`claude-opus-5-5`) was released.

The end-of-life column needs a qualifier. Anthropic's commitment is that Claude Opus 5.5 will be retired "not sooner than September 22, 2027", one year after its release. That date is the earliest possible retirement, not a scheduled shutdown, so record it as "no earlier than 2027-09-22" rather than as a fixed deadline.

If your sheet has a status column, the value is "Active (legacy)": the model remains available, while Claude Opus 5.6 is the current Opus model and the suggested migration target.